**Q: Which part of the AskUserQuestion previews demo puts Claude's HTML on screen, and does it inject it raw?**

The rendering happens in `QuestionView`, a React component in `client/App.tsx` of the Claude Agent SDK's AskUserQuestion HTML previews demo (anthropics/claude-agent-sdk-demos). Options from the `AskUserQuestion` tool can carry `opt.preview`, an HTML fragment that Claude generates to show what the choice looks like. `QuestionView` displays that fragment using React's `dangerouslySetInnerHTML`.

The HTML is not inserted raw, because the client sanitizes it with DOMPurify. That is in addition to a step in the SDK itself, which strips `<script>` and `<style>` tags from the preview before the server's callback sees it.